**Q: Zoom plugin, LLM Team Chat bot use case: client ID and secret are the only Zoom env vars I need, right?**

No, the list has five. The Zoom plugin's "AI-Powered Team Chat Bot with LLM Integration" use case, in the anthropics/knowledge-work-plugins repository, groups these Team Chat environment variables together and notes that they come from the zoom-team-chat skill, the primary skill for chatbot functionality:

```bash
# Team Chat (from zoom-team-chat skill)
ZOOM_CLIENT_ID=
ZOOM_CLIENT_SECRET=
ZOOM_BOT_JID=
ZOOM_VERIFICATION_TOKEN=
ZOOM_ACCOUNT_ID=
```

Besides `ZOOM_CLIENT_ID` and `ZOOM_CLIENT_SECRET`, you set `ZOOM_BOT_JID`, `ZOOM_VERIFICATION_TOKEN` and `ZOOM_ACCOUNT_ID`. All five appear with blank values for you to fill in. The key for the language model and the server port are listed separately, under their own headings.